**The `timeout` wrapper in the Claude Code base action**

The `timeout` command wrapper is the mechanism the Claude Code base action uses to enforce timeouts. The base action is a GitHub Action, kept in the `base-action` directory of anthropics/claude-code-action, that runs Claude Code within GitHub workflows. Its CLAUDE.md records this among the important technical details with the words "Timeout enforcement via `timeout` command wrapper."